URL validation in the Claude API's web fetch tool rejects addresses whose only appearance is in certain places. Claude's own output doesn't qualify, and neither does the system prompt. Results from other server-side tools, such as code execution, the MCP connector or tool search, are also not an allowed origin. A URL placed in the system prompt becomes fetchable once it is repeated in a user message.